A chat bot for a newsroom's data desk answers "show my Claude jobs" with a short list and a button labeled "Older". Looping over everything would flood the channel, so the developer wants to step through the history one chunk per click.

The Anthropic Python SDK allows manual paging on a `list()` result. Instead of iterating the returned object, which would walk all pages, the bot keeps it as a page object. For Message Batches (asynchronous jobs of Messages API requests):

```python
import anthropic

client = anthropic.Anthropic()

first_page = client.messages.batches.list(limit=20)
for batch in first_page.data:
    print(batch.id, batch.processing_status)

if first_page.has_next_page():
    second_page = first_page.get_next_page()
```

`first_page.data` holds that page's items. `has_next_page()` tells the bot whether to draw the button, and `get_next_page()` fetches what the button reveals. The page object also offers `next_page_info()`, and its cursor is available as `first_page.last_id`.